**Troubleshooting: Get RBAC Role returns 400 or 404**

*Symptom.* A call to `GET /v1/organizations/rbac_roles/{rbac_role_id}`, the beta Get RBAC Role endpoint of the Claude API, fails and no role comes back.

*First check.* Open the response body and read `error.details.error_code`. The error codes that are specific to this endpoint are reported in that field. Three of them are defined.

*HTTP 400.* Two codes share this status: `organization_type_not_supported` and `parent_organization_required`. Since the status is the same for both, only the value of `error.details.error_code` tells you which one you received. While investigating, confirm what kind of organization is making the call, because the RBAC Roles API is offered to Claude Enterprise organizations and to no others.

*HTTP 404.* The endpoint-specific code for this status is `rbac_role_not_found`. Inspect the value that you placed in the `rbac_role_id` path parameter, which has to be the ID of the RBAC Role. It is easy to confuse the ID with the role's `display_name`. An example role has the ID `rbac_role_016J8xVtKpDq3Wy9ZmN2hR4s` and the display name "Project Editor", and it is the first of these that belongs in the path.

*Any other failure.* The three codes above are not the full set of possible errors. Like any method of the Claude API, Get RBAC Role can also answer with the API's general HTTP errors.